The address ua.makebox.ai is the service that a Claude marketplace plugin for Horoshop (Хорошоп) stores connects to, as its listing states. The connection is made through a connector named Makebox Horoshop. This connector ships as part of Store Manager for Horoshop by MakeBox, the plugin that lets a seller manage a Horoshop online store from chat and approve every change.